Killing a self-hosted worker in Claude Managed Agents can leave a memory store's local directory on disk, and that remnant blocks a later mount of the store. The remedy is to delete the directory that the worker names, at the cost of whatever unsynced changes it holds. This case is identified in the worker log by the message `something already exists at the memory store's path`. It applies to the SDK environment worker, which downloads each store to `/mnt/memory/<store-name>/`.